`CMA_STORE__CREDENTIALS_ENCRYPTION_KEY` is the environment variable for `store.credentials_encryption_key`, the key that encrypts stored credentials in the PostgreSQL database of a self-hosted Claude Managed Agents server. Kubernetes installs have a specific requirement for it: the Secret that holds the server's keys must contain an entry with this name. An entry with an empty value meets that requirement, but leaving the entry out doesn't.